A paralegal at a small firm is asked to pull up the record of decisions on a client engagement, along with the attorney's scratch notes. She has to know where on disk they are kept.

The product-legal plugin in Anthropic's `anthropics/claude-for-legal` repository keeps all matter data under `~/.claude/plugins/config/claude-for-legal/product-legal/matters/`. Its `matter-workspace` skill gives each matter a folder named by its slug, the matter's short name:

```
matters/
└── <slug>/
    ├── matter.md
    ├── history.md
    ├── notes.md
    └── outputs/
```

`matter.md` records the client, counterparty, matter type, key facts and overrides. `history.md` is a dated log of events, decisions, drafts and reviews, so the decisions she wants are there. `notes.md` holds free-form working notes. The `outputs/` subfolder is optional and stores skill outputs for that matter.